**Our tenant-wide cost report in Claude for Government started failing after one department changed its settings. The 400 says `organization_excluded`. How do I get the report running again?**

The request covers an organization that is excluded from tenant usage keys, the beta keys that read usage and estimated cost across organizations through the Analytics API. The related code `all_organizations_excluded` is also a 400 with the same fixes.

To read only the other organizations, add `allow_excluded_organizations=true`, or list the ones you want in `organization_ids[]`. An organization that you don't name there, such as one created later, is left out without an error. An excluded organization's usage isn't in `data`, so a missing row doesn't mean zero.

To read every organization, open the tenant Config page, choose **Must use this value** for **Tenant usage keys**, and save.